No automatic shrinking takes place when an application hands Claude a desktop capture or a zoomed-in region as a tool result. If the picture is bigger than the model's image size limits allow, the Claude API responds with a validation error. Declaring a screen width and height is no way around this, because the tool definition accepts neither. These are the rules of the computer use toolset, `computer_toolset_20260801`, which expects the application to fit every image to the limits first.